IP allowlisting (beta) rejects Claude API requests to covered endpoints when they originate from an address that isn't on the organization's list of allowed IP ranges. The Messages API is one such endpoint. It answers a request from a disallowed address with HTTP status 403, the error type `permission_error`, and this message:

```
Your IP address isn't in this organization's allowed range.
```